# The bootstrap exchange in Claude Desktop

A bootstrap server is an HTTPS endpoint that an organization hosts to authenticate each Claude Desktop user and return that user's configuration as JSON. The app finds it through the `bootstrapUrl` setting on the device and fetches the configuration with one `GET`:

```http
GET /user/bootstrap HTTP/1.1
Host: YOUR_BOOTSTRAP_HOST
Authorization: Bearer eyJhbGciOiJSUzI1NiIs...
If-None-Match: "abc123"
```

The path `/user/bootstrap` is only an example. No path is required, and the app requests whatever `bootstrapUrl` contains. `If-None-Match` appears when the app already holds a cached response. In request-headers mode, where configured headers authenticate the app in place of a per-user sign-in, those headers supply the `Authorization` line.

Two limits govern the request. It times out after 30 seconds, and redirects are never followed. Any `3xx` counts as an error, which stops an open redirect on the same origin from exfiltrating the bearer token.

A successful answer is `200 OK` with `Content-Type: application/json`. The body is a JSON object whose keys come from the published response schema and match the managed-configuration key names exactly. Devices running a release before Claude Desktop 19.28495.0 need the earlier name of any key that has one. Unrecognized keys are ignored, while an invalid value can switch a restriction on.

The app parses and applies a `200`, and a `304` makes it re-serve its cached response. `401` and `403` have their own sign-in handling. Every other non-2xx status, and every `3xx`, is a fetch error: the app uses the last good response from the current session when there is one, and otherwise remains in the degraded sign-in state.